# Design note: where Claude for M365 telemetry goes while collector settings load

**Scope.** This note covers Claude Enterprise organizations whose administrator has set a custom OpenTelemetry collector for the Claude add-ins in Excel, PowerPoint, Word, and Outlook. The settings, `otlp_endpoint` (base URL), `otlp_protocol`, and the optional `otlp_headers` (authentication headers), live in the Claude admin console at Organization settings, Data and privacy, Monitoring, Office Agents. The timing below holds only for a collector set in that console.

**Reading the settings.** Two events trigger a read: the add-in loading and a user signing in. The add-in waits up to 15 seconds for an answer. A failed read is followed by as many as three more attempts over the next two minutes, which makes four in total.

**Routing by state.**

| State | Traces and diagnostic logs go to |
| - | - |
| No answer yet | Anthropic's collector, through the allowlist filter |
| All four reads failed | Anthropic's collector, through the same filter, until a later read succeeds |
| Valid address read | Your collector |
| Refused address loaded | Neither collector |

The allowlist filter strips prompt and tool content. Telemetry sent in the first two states does not go to your collector, and after four failures the successful read usually comes when the add-in next loads.

**A refused address is a different case.** The add-in rejects faulty addresses, for example one that is not a valid URL. From the moment it loads such an address until a corrected one takes effect, it sends no traces or logs at all, and it does not send the headers you configured. The metrics and usage events that go to Anthropic are unaffected. They report that a refusal happened and omit the address.